Within one customer-managed key (CMEK), the key material can be rotated without a matching step in the Claude Console. A CMEK is the key you hold in AWS KMS, Google Cloud KMS, or Azure Key Vault, which Anthropic uses to encrypt your data. After rotation, a Claude Platform workspace stays attached to that same key. This applies only to new material inside the same key, because an attached key can't be detached or swapped for another.